Fans ask a concert discovery app about tour dates and venue changes, details that shift weekly. The app gives Claude Opus 4.8 web search tools, but the model often answers without touching them. The prompt only mentions that search exists.

Claude Opus 4.8 leans toward reasoning over tool calls, and a prompt can shift that by instructing the model explicitly about when and how to use its tools. For unused web search tools, the prompt should clearly describe why and how the model should search. The developer might write:

```text
Tour dates and venues change often, so search the web before answering any question about them. Search by artist name and city.
```

The first sentence gives the reason and the moment, and the second gives the method. Raising the effort setting to `high` or `xhigh` is another lever for more tool use.